Rejection or lost reasoning: those are the two outcomes after an invalid history edit on a Claude model that enforces checking of thinking blocks. With no opt-in, the Claude API refuses the request. With the opt-in request field and its beta header, the offending blocks are dropped and not charged, and the same header is required to see the dropped blocks listed in the response. The second path may not be cheaper overall, as the model can spend new thinking to reconstruct them. This is the behavior of the preserved-thinking check, and it changes with releases.